**Bling MCP product tools: read-only, right?**

No. The tool list for Bling MCP in the Claude marketplace includes several product tools whose names begin with "create." Bling MCP is the Model Context Protocol connector that links a Bling ERP account to Claude, and its product-related tools include `createProduct`, `getProduct`, `createProductCategory`, `createProductGroup` and `createProductSupplier`. Of those five, `getProduct` is the one named for retrieval. The other four are named for creating a product, a product category, a product group and a product supplier respectively.